**The step before syncing from GitLab**

Rafael builds internal tools at a manufacturer that runs its own GitLab server. He has a project full of Claude plugins for the planning staff and asks what has to be in place before claude.ai can read it.

Organization plugin sync needs a GitLab configuration for the host first. The configuration holds the access token that sync uses to read the repository, and the requirement applies equally to gitlab.com and to self-managed instances. An Owner adds it at **Organization settings > Git providers**, so Rafael, who isn't an Owner, has to ask one to do it for the company's host.

GitLab configurations are in public beta, and they apply only to plugin marketplace sync, meaning the syncing of a repository that lists the organization's plugins. Once the configuration exists, **Sync from GitLab** adds the project.